Session files can be lost on a Kubernetes deployment of self-hosted Claude Managed Agents through a network edit made at the wrong moment. The risky edits are switching the proxy or changing `ANTHROPIC_BASE_URL` for the process that manages sandboxes while that process is live. That process is the dispatcher, and it has to be shut down first. Operators who upgrade from 0.16.0 or earlier with a proxy, firewall, or model gateway in the path should plan a dispatcher stop ahead of any such edit.